**The `init` system message and failed MCP servers (Claude Agent SDK)**

The `system` message with subtype `init` is emitted at the start of each Claude Agent SDK query and carries a connection status for every MCP (Model Context Protocol) server. Looping over its server list and testing for `"failed"` shows which servers did not connect. In both snippets, `message` is one of the messages yielded by `query()`.

```typescript
if (message.type === "system" && message.subtype === "init") {
  for (const server of message.mcp_servers) {
    if (server.status === "failed") {
      console.error(`Server ${server.name} failed to connect`);
    }
  }
}
```

```python
if isinstance(message, SystemMessage) and message.subtype == "init":
    for server in message.data.get("mcp_servers", []):
        if server.get("status") == "failed":
            print(f"Server {server['name']} failed to connect")
```